**Q: Claude Code, API key, long session. How do I see what I've spent so far?**

Type this at the Claude Code prompt:

```
/cost
```

For people signed in with an API key (Console, Bedrock, Vertex, or Microsoft Foundry), `/cost` shows the running spend for the current session. Keep in mind that the figure covers the session you are in. The command is useful because API key usage in Claude Code is pay-as-you-go and billed per token, with no hard stop, so the account is charged for what it uses.